`SendMessage` relays messages between Claude sessions, and Claude Code 2.1.166 hardened how those messages are treated. A message relayed through `SendMessage` from another Claude session no longer carries user authority. As a result, the receiving session refuses permission requests that reach it this way, and auto mode blocks them.